Among its language red flags, the SEC compliance checklist of Anthropic's Claude for Financial Advisors plugin (a July 2026 snapshot) lists "best," "top," "#1" and "leading" when they appear without substantiation and a source. It flags superlatives about past picks that lack fair-and-balanced context. It also flags "approved/vetted by the SEC" and the use of "RIA" (registered investment adviser) as a credential that implies endorsement.